A knitting-pattern assistant on Claude Platform on AWS returns something unexpected, and its developer drafts a support message that identifies the call only by time of day. A precise handle already exists: each response includes two request IDs in its headers, and the right one depends on who will read it.

| Header | Role | When to use it |
| --- | --- | --- |
| `x-amzn-requestid` | AWS request ID, primary | Investigating with AWS tooling, or contacting AWS support |
| `request-id` | Anthropic request ID, secondary | Contacting Anthropic support |

The AWS request ID is the one indexed in AWS CloudTrail, so it is the value to search for there. Inference calls appear in CloudTrail only if data event logging has been configured. A message to Anthropic support about the pattern request should quote `request-id`. Saving both headers with each call leaves the developer ready for either route.